An admin who has just created a staff organization for the Enterprise Frontier Safeguards (EFS) beta may need to pause. When the portal says ZDR is being copied, three actions would each stop the copy: setting up EFS in the new organization, setting up a customer-managed key there, or turning off Anthropic Human Review. Claude requests from that organization are also retained during this period, though other organizations see no effect. The wait ends when Legacy zero data retention (Legacy ZDR) is on.